An ERP account can contain a record type without holding any records for a particular plant, which is different from the type being missing altogether. The sample ERP scope section in Claude for Manufacturing's `onboarding` skill shows both cases on its Record types line, where each record type gets a status: `workorder` is "absent", types such as `item` and `vendor` are "present", and `itemfulfillment` carries the third status, "present, none for this plant".